The Anthropic Admin API is the part of Claude Platform served under `https://api.anthropic.com/v1/organizations/*`. Its job is programmatic management of the organization itself, and it does not send messages to Claude. It handles members and roles, invites, workspaces and workspace members, API keys, rate limit reports, usage and cost reports, service accounts, workload identity federation (WIF) and customer-managed encryption keys (CMEK). User profiles for end customers belong to a separate API.